A greenhouse-automation company's chat bot lets engineers edit the networks permitted to call Claude. When an edit is refused, the bot digs addresses out of the message text with a regular expression, and it often grabs the wrong one.

Parsing is unnecessary, because the beta IP allowlist Admin API (header `admin-ip-allowlist-2026-10-22`) returns structured fields. The code is in `error.details.error_code`, and helper fields sit beside it in `error.details`. Three 400 errors carry one:

- `ip_allowlist_would_lock_out` has `current_ip`. The allowlist is on and the new list leaves out the sender's address, so add a range that covers that address.
- `ip_allowlist_duplicate_range` has `ip_range`. Two entries are the same network, so keep one entry for it.
- `ip_allowlist_range_too_broad` has `ip_range`. Split that range into narrower ones.

The bot can branch on the code and quote the field. A refused request saves nothing.